The alts-brief skill in Anthropic's Claude for Financial Advisors plugin does not count a platform error as an answer about a field, because an error says nothing about whether the platform holds it. A field that an error kept from a read is marked "— pending [source]" (nothing has answered yet), in an `OK` read as in a `PARTIAL` one, and the error is quoted under the table. A field that a source already answered without stays "not available", even if a follow-up call errors or is refused. No field carries both markers.